A team lead plans to use Anthropic's Browser Automation Demo as a template for an internal tool, and she is curious whose code it builds on and where that is acknowledged.

The README for `browser-use-demo`, in the claude-quickstarts repository, states under Attribution: "This software includes components from Microsoft Playwright." It directs readers to the demo's NOTICE file for details, so that file is the place to look.

Playwright is the library that drives the browser here. All browser actions, including navigate, click, type, scroll and `form_input`, are implemented as methods in `browser_use_demo/tools/browser.py` using Playwright's async API. The README's separate Credits list says the demo is built with the Anthropic Claude API, Playwright, Streamlit and NoVNC.